A beekeeping supplies co-op wants one assistant to read long pest-control articles, chart honey prices and recall each member's hive notes from earlier chats. The developer has seen tidy two-tool recipes and fears having to pick just one.

No such limit applies. Anthropic-provided tools on Claude Platform are designed to work together, and common patterns pair a tool that gathers or discovers with one that processes or acts. The standard patterns are research (web search + code execution), coding (text editor + bash), cite-then-fetch (web search + web fetch), long-running (memory + any tools), computer use and browser use. They are starting points, not prescriptions, so the co-op can mix three of them:

```json
{
  "tools": [
    { "type": "web_search_20260209", "name": "web_search" },
    { "type": "web_fetch_20260209", "name": "web_fetch" },
    { "type": "code_execution_20260521", "name": "code_execution" },
    { "type": "memory_20250818", "name": "memory" }
  ]
}
```